talking-with-the-person is the skill in the Dazzer plugin for Claude that describes how output is written for its reader. The reader is named first, the answer or next action leads, and plain words are sized to the need. The skill also covers leaving out jargon and padding. It is one of seven skills in the plugin, which provides a memory that a person and their team's AI tools read from and save to.